**Starting a spend dashboard from scratch: where should the numbers come from?** *An older blog post I saved says the only way to get Anthropic usage and cost data is to hit two report URLs by hand.*

Those two reports still work, but they are no longer the only route. `GET /v1/organizations/usage_report/messages` and `GET /v1/organizations/cost_report` are legacy Admin API endpoints: still supported, absent from the SDKs, and callable only with raw HTTP.

The other route is the Usage and Cost Analytics API, available in the SDKs as `client.beta.organization.analytics.usage` and `client.beta.organization.analytics.cost`. It serves Claude Console and Claude Enterprise organizations alike. If you want the dashboard built on SDK calls, use that one. Don't confuse it with the Claude Enterprise Analytics API, a separate API that shares the `.analytics` accessor.